**Retention of files attached or saved in Claude**

Your own machine holds any file that Claude Code saves to it from a connected app. A file attached or saved in a chat or cloud session is different: it remains tied to that chat or session, and Anthropic's data retention practices decide how it is kept and deleted, whether the consumer-plan practices or those for Team and Enterprise. This split applies to file transfers with connectors, Claude's beta feature for exchanging files with apps.